**We added a second MCP server behind a tunnel where our private OAuth server already has a route and split metadata. Could sign-in still fail for the new one?**

It can, because the check is made on each MCP server's own document. With a Claude Enterprise MCP tunnel whose OAuth authorization server is inside your network, or blocks Anthropic through a source-IP allowlist, and has a route plus split metadata, look at the new server's `/.well-known/oauth-protected-resource`. Its `authorization_servers` field needs to list the hostname of the authorization server's route, or sign-in can fail. Edit the document if the hostname is missing. Once it is listed, the Owner follows the standard custom connector steps in claude.ai, leaving **Tunnel OAuth configuration** off.